**Q: What resolution for nano-banana-2 edits in QuickDesign UGC videos, and what does each cost?**

The QuickDesign plugin's UGC video pipeline defaults to `--resolution 2K` for talking-head, selfie or lifestyle videos, where the person is the focal point. It passes over 1K because, by its account, 1K leaves Seedance (the pipeline assumes Seedance 2.0 R2V) no headroom for clean 1080p output.

It switches to `--resolution 4K` when the video integrates a product, meaning the person holds, wears or showcases a specific item whose label, texture or detail matters.

The approximate cost per nano-banana-2 edit is:

| Resolution | Credits per edit |
|---|---|
| 1K | about 12 |
| 2K | about 24 |
| 4K | about 48 |